**Q: All I know is a colleague's email address, and she needs the developer role in our Claude Console organization. How do I do that in Python?**

The Admin API's role update takes her `user_...` ID, so look that up first. Items from `client.organization.users.list` show `id`, `email` and `role`. Match on the email, then pass the ID and the new role to `client.organization.users.update`:

```python
import anthropic

client = anthropic.Anthropic()

for member in client.organization.users.list(limit=10):
    if member.email == "user@example.com":
        user = client.organization.users.update(member.id, role="developer")
        print(user.id, user.role)
        break
```

The call returns the user with `id` and `role`. The `developer` role can use the playground and manage API keys. In a Claude Console organization, run the update with an access token in `ANTHROPIC_AUTH_TOKEN` and `ANTHROPIC_API_KEY` unset. With both set, the SDK sends the key.